A developer who wants a complete, runnable program showing how the Claude API is called in a particular language can find one in Anthropic's GitHub repository for that language's SDK. For Java, that means `https://github.com/anthropics/anthropic-sdk-java`; for Ruby, `https://github.com/anthropics/anthropic-sdk-ruby`. All eight SDK repositories keep these programs, with their precise per-language syntax, in the same place: the directory named `examples/`.